Dispatchers using a Claude-powered freight routing tool say that some requests hang for a long time. The developer's eval results show nothing like it: every `latency_s` value written by the eval runner scaffold, the starter script that executes the test cases, looks reasonable. She suspects that some calls fail and get retried.

The scaffold's `latency_s` leaves out both retry waits and failed attempts. A task that failed once, waited, and then succeeded is slower for a dispatcher than that field shows. When retries may be part of the slow tail, these delays need to be recorded separately. The developer extends her runner to log, per task, the time spent waiting between retries and the time spent on failed attempts. She can then look at those figures alongside `latency_s` when hill-climbing for latency.